Fetching just the single newest event for an organization takes one cURL command against Anthropic's Compliance API:

```bash
curl --fail-with-body -sS \
  "https://api.anthropic.com/v1/compliance/activities?limit=1" \
  -H "x-api-key: $ANTHROPIC_COMPLIANCE_ACCESS_KEY" \
  -H "anthropic-version: 2026-10-21"
```

The endpoint it reaches is the Activity Feed, which sorts newest first. This form authenticates with a key. An organization on Claude Models on Google Cloud (Anthropic managed) or on Claude Platform on AWS does not use a key and instead calls the feed with that platform's own base URL and credentials.